`evaluated_permission` is the value on a Claude Managed Agents (beta) tool call that reports the outcome of the permission policy for that call. It is one of `allow`, `ask` or `deny`. Custom tools are executed by your application, so your code must read this value on every custom tool call before running the tool. The Java and PHP SDKs spell the field `evaluatedPermission`, and the C# and Go SDKs spell it `EvaluatedPermission`.